**Using a Valibot schema for a tool in the Anthropic TypeScript SDK**

To give a tool a Valibot input schema, build the object with `v.object`, describe a field with `v.pipe` and `v.description`, and set a default choice with `v.optional` and `v.picklist`. Two imports are needed besides the SDK's beta helper `betaStandardSchemaTool`: `valibot` and `@valibot/to-json-schema`. The function from the second package that goes around the schema is `toStandardJsonSchema`.

```ts
import * as v from 'valibot';
import { toStandardJsonSchema } from '@valibot/to-json-schema';
import { betaStandardSchemaTool } from '@anthropic-ai/sdk/helpers/beta/standard-schema';

const tool = betaStandardSchemaTool({
  name: 'get_weather',
  description: 'Get the current weather in a given location',
  inputSchema: toStandardJsonSchema(
    v.object({
      location: v.pipe(v.string(), v.description('The city and state, e.g. San Francisco, CA')),
      unit: v.optional(v.picklist(['celsius', 'fahrenheit']), 'fahrenheit'),
    }),
  ),
  run: async (input) => `Weather for ${input.location} in ${input.unit}`,
});
```